**Four presentation jobs in one week**

Hana is a management consultant with a crowded week. On Monday she must start a board presentation from a blank file. On Tuesday a client report needs an extra section. A junior analyst's draft is wall-to-wall paragraphs, and a partner's slides need a read-through before Friday's meeting. She wonders whether one tool helps with all of it.

Each task matches a typical use of Claude for PowerPoint, the Claude add-in for PowerPoint. It can help with building a board deck from scratch, adding a section to a client deliverable, converting a text-heavy draft into something visual, and reviewing a deck before a meeting. Hana can turn to Claude for all four. It takes on slide generation, formatting, layout and restructuring, and for the review it can summarize the deck's argument slide by slide.